**Tearing down a demo in PHP. It has one Managed Agents session and one environment. What do the delete calls look like, and does order matter?**

Each delete call in the Claude PHP SDK takes the ID of the object being removed, and both live under `$client->beta`. Order matters because of a rule on environments: one can be deleted only if no sessions reference it. Remove the session first, then the environment:

```php
$client->beta->sessions->delete($session->id);
$client->beta->environments->delete($environment->id);
```

If other sessions still reference that environment, it is not eligible for deletion. In that case `$client->beta->environments->archive($environment->id)` makes it read-only while those sessions continue.